**Routing Claude API refusals by type without breaking on new values**

To sort refused Claude API requests by type, code needs a value built for comparison, a default path for values it has never seen, and a path for no value at all. The last case occurs when a refusal matches no named category: `null` is then the settled answer, for the machine-readable field and the display text alike. Matching strings inside the display text, `explanation`, is the wrong approach. The field to branch on is `category` in `stop_details`. In Python, on the parsed JSON body:

```python
category = message["stop_details"]["category"]
label = category if category is not None else "uncategorized"
```